**Setting up my first vault credential in Terraform and nervous about where the secret goes.** *Everyone warns me that state files record whatever you type. Does that apply to `anthropic_beta_vault_credential` in the Anthropic provider? Anything special I have to do?*

The secret arguments on that resource, for example `token_wo` and `secret_value_wo`, are write-only. Terraform passes a write-only value to the API and never stores it in state or in plans.

Your part is the variable that supplies the value. Declare it with `ephemeral = true`:

```hcl
variable "mcp_token" {
  type      = string
  ephemeral = true
}
```

Then pass `var.mcp_token` to `token_wo`. One consequence to remember for later: Terraform can't see changes to write-only values, so sending a new token means changing `token_wo_version` too.